A team lead at a travel company submits a detailed account of his group's week for the all-staff recap, along with a reminder that already went out on Monday and a note meant for six people. The editor cuts all three, and he asks why.

Her choices match the company newsletter guide in the internal-comms skill of Anthropic's anthropics/skills GitHub repository. The guide tells Claude to avoid three things in a company-wide newsletter: overly granular team updates, information only relevant to small groups, and duplicate information that has already been communicated.

His detailed account is a granular team update, which the guide says to save for 3Ps, a separate kind of update. The note for six people concerns only a small group, and Monday's reminder duplicates something staff have already received.